**I'm contracting on a Claude app that came with test cases. Which questions go to the client instead of being worked out from the files?**

Two should be asked directly and never inferred. First, are these inputs still representative of real traffic? Second, where did the expected outputs come from: were they human-written, human-verified, or produced by a model, and if so, which model? The second answer shapes the grading, because expected outputs from a model being compared make reference-match scoring reward imitation of that model. Pair the client's answers with your own audit of the cases, runner and grader before deciding how much of the existing eval to reuse.